**Isn't it cleaner to register one issuer per Google Cloud product, say "gcp-run" and "gcp-gke", when federating to the Claude API?**

No, one federation issuer is enough. In Workload Identity Federation, the issuer tells Anthropic who signs the identity tokens, and Cloud Run, GCE, Cloud Functions, App Engine and GKE with Workload Identity all get tokens from `https://accounts.google.com`. Register it once:

```json
{
  "name": "gcp",
  "issuer_url": "https://accounts.google.com",
  "jwks": { "type": "discovery" }
}
```

The `jwks` type is `discovery` because Google publishes its OpenID Connect (OIDC) discovery document publicly. To tell workloads apart, create federation rules, each matching its own Google service account's claims. The exception is GKE pods that use the cluster's own OIDC issuer with a projected `serviceAccountToken` volume; that path uses a cluster-specific issuer.